Estimating how likely a registered clinical trial is to meet its goal, with citations and an inspectable simulation model alongside the number, is the job of a Claude Science skill from Anthropic. A researcher hands over the NCT id that identifies the trial on ClinicalTrials.gov, states a question, and points Claude to a folder of files. Back come the probability of success, a report that cites its sources, and the model behind the estimate. That skill is Clinical Trial Forecast, found in the GitHub repository `anthropics/life-sciences`.